Between a sum of money and a capped Claude Managed Agents (beta) session there is one wrapping step. The Anthropic Rust SDK first describes the sum as a `BetaMonetaryAmount`, whose amount is a string counted in cents and whose currency is a `BetaCurrency`. The session parameters then receive it inside a budget value, which `BetaManagedAgentsBudget::limit(cap)` produces. All of this happens before creation, since an existing session cannot be given a budget.

```rust
let cap = BetaMonetaryAmount::builder().amount("500").currency(BetaCurrency::Usd).build(); // $5
let params = SessionCreateParams::builder()
    .agent(&agent_id)
    .environment_id(&environment_id)
    .build()
    .budget(BetaManagedAgentsBudget::limit(cap));
```